**Over one million users in a first week**

More than one million people tried one of Anthropic's products during its first week, by the company's own count, and that product was Claude Design. Anthropic gave the figure while restating what the product is for. A deadline usually limits how many design directions a person can explore, and Anthropic wants users to explore more than that. It also aims to make handing work off, whether for polishing or for building, as easy as it can be.